**I already have `anthropic-java` in my build. Do I swap it out to use Claude Platform on AWS from Java?**

Keep it and add a second dependency. Claude Platform on AWS, the Anthropic-operated service on AWS infrastructure, needs `com.anthropic:anthropic-java-aws` alongside `anthropic-java`, and the two must be at the same version. In Java you plug an AWS backend into the `AnthropicOkHttpClient` builder:

```java
import com.anthropic.aws.backends.AwsBackend;
```

```java
AnthropicOkHttpClient.builder()
    .backend(AwsBackend.fromEnv())
    .build();
```

Before running this, set `AWS_REGION` and `ANTHROPIC_AWS_WORKSPACE_ID`, which hold the AWS region and your Claude workspace ID. Both are required and have no default. The client you get back is used like the regular one, with bare model IDs such as `claude-opus-5-6`.